With directly uploaded files, the amendment-history skill in Anthropic's claude-for-legal commercial-legal plugin tells Claude to infer the order from titles like "Amendment No. 1", "Second Amendment" or "Addendum A", or from dates in filenames and headers, and to proceed without asking. Confirmation is requested only if filenames give no indication of sequence, if dates are absent from both filenames and document headers, or if two documents appear to be the same amendment version.